A Bedrock request that arrives at AWS as `arn:aws:sts::<account>:assumed-role/<role>/<email>` identifies the developer who made it by the final segment of the ARN. To turn those principals into cost figures, enable AWS's IAM principal cost allocation and use a billing export that contains IAM principal data. Claude apps gateway produces these principals by assuming the role hourly for each developer, with the email as session name. The configuration behind this is `assume_role` with `session_name: email` on the Amazon Bedrock upstream, which requires Claude Code v2.1.281 or later on the gateway.